**Claude for Excel: tracing broken references**

Claude for Excel catches broken references and follows where they cascade. It shows every affected cell across the sheets at once, so the user understands the scope of a problem before fixing anything. In the Claude Academy HR headcount planning tutorial, the user asked only for a walkthrough of the workbook, yet Claude also flagged #REF! errors (broken cell references) and mapped each cell they affected across three sheets. Claude for Excel is available on all paid plans.